Each classic project in Claude Cowork has four things of its own. Instructions hold tone, formatting, or rules that guide how Claude works on all tasks in the project. Scheduled tasks are recurring tasks specific to the project. Context is material for Claude to reference: a local folder, a linked chat project, or a pasted URL. Memory lets Claude remember context from the user's work within the project.